**Mixing an inline toolset with custom tools kept in files**

A Claude API agent can keep its toolset entry inline while its custom tools, each with `"type": "custom"`, `name`, `description` and `input_schema`, live in their own YAML or JSON files. In `agents/reviewer.md`:

```yaml
tools:
  - type: agent_toolset_20260401
  - ./tools/*.json
```

`ant apply` (`ant` CLI 1.30.0 or later) inserts each matched file's contents, a single tool or a list, where the glob stands. A file that would also be read as an agent is refused, so store files like `get_ci_status.json` in a subdirectory such as `agents/tools/`.